A research director wants Claude to help with the earnings-night model update. She needs a way to check whether the results are good, and a way to pass along how her strongest analysts handle the job. Anthropic's guide "The AI investment firm" treats both needs in one step: "Build the eval and write the skill." The eval is the test, and the guide recommends building its test set from the team's real work, so the director draws her cases from updates her analysts have actually done. The skill is the written method, and the guide recommends having the people who do the work best write down how they do it. The eval later shows when the process is ready for the next stage.